**Where to find guidance on writing or revising a skill**

A user who wants to give Claude specialized knowledge, workflows, or tool integrations can do so by writing a skill, either from scratch or by revising one that already exists. Both cases are covered by a guide that is itself packaged as a skill. It lives in Anthropic's anthropics/financial-services repository on GitHub, inside the financial-analysis vertical plugin, at `plugins/vertical-plugins/financial-analysis/skills/skill-creator/SKILL.md`, and its name is `skill-creator`.